**Recording cost when a run fails**

Victor operates a batch job that labels product photos' descriptions overnight. He saves each run's cost on the line after the loop, so failed runs never get a cost recorded.

In the Claude Agent SDK, a single-shot `query()` throws in TypeScript, or raises in Python, after yielding an error result. Code inside the loop has already seen that result and its `total_cost_usd`, so Victor captures the value there:

```typescript
import { query } from "@anthropic-ai/claude-agent-sdk";

let lastCost = 0;
try {
  for await (const message of query({ prompt: "Summarize this project" })) {
    if (message.type === "result" && message.total_cost_usd > 0) {
      lastCost = message.total_cost_usd;
    }
  }
} catch (error) {
  console.error(`Failed, estimate so far $${lastCost}: ${error}`);
}
```

Connection or process failures yield no result message at all, so the error handler can't assume that a cost was seen. The nonzero check matters because the final result of a session crash may carry the estimate zeroed.